An agency account lead manages twelve clients, and no two use the same mix of tools. One advertises on TikTok and keeps its deals in Pipedrive. Another buys LinkedIn ads and runs its sales in Salesforce. Before adopting a reporting tool, she needs to check that it covers each client's platforms.

Windsor.ai for CRM & Pipeline, a Claude marketplace plugin, works with twelve named services. The ad platforms are Meta Ads, Google Ads, TikTok Ads, LinkedIn Ads and Microsoft Ads. The analytics service is GA4, short for Google Analytics 4. The customer relationship management (CRM) systems are GoHighLevel, HubSpot, Salesforce, Pipedrive, Zoho CRM and ActiveCampaign. Both of her example clients are covered, since TikTok Ads, Pipedrive, LinkedIn Ads and Salesforce are all on that list. She can check the other ten clients against the same names.